The GitLab webhook token for a plugin marketplace synced to your organization on claude.ai is the value Claude gives you to add in the GitLab project under **Settings > Webhooks** when the access token can't create the webhook. Claude displays it once. If you lose it, replace the webhook to get a new token, and expect the old token to stop working. GitLab configurations, which this sync depends on, are in public beta.